**Listing only marketplaces fed from one place**

Before a repository cleanup, Fatima, a release manager at a fintech startup, needs to know which of the company's plugin marketplaces pull their Plugins from GitLab, leaving out the ones filled by upload.

She filters with the optional `source` argument of the `anthropic_beta_plugin_marketplaces` data source, part of the public-beta Anthropic Terraform provider. Only marketplaces with the given `source` are returned. `manual` matches those whose Plugins are uploaded, while `github`, `gitlab` and `public_git` match those synchronized from a Git repository.

```hcl
data "anthropic_beta_plugin_marketplaces" "from_gitlab" {
  source = "gitlab"
}
```

A fifth value, `directory`, appears among the available values and stands for Anthropic's own catalog. That catalog is never listed by this data source, so filtering on `directory` is not a way to browse it.